Someone on a restaurant-software team is drafting a runbook and writes: "Turn off our key to lock everything in the bucket; customers won't notice." The team offers Claude-based menu writing to restaurant groups through Enterprise Frontier Safeguards (EFS) on Google Cloud, which is in beta (Preview) and stores retained data in the team's Cloud Storage bucket.

Both halves of that sentence are wrong. Bringing your own encryption key is an optional part of EFS, and disabling it does cut off access to the records, the encrypted copies of prompts and responses. It also stops end customers' requests, so the restaurant groups would lose their Claude features. And its reach is limited: Safety Cases and the readable text copies of flagged prompts and responses are covered by the bucket's own encryption, so the key doesn't protect them. The runbook should list the service interruption and name those two exceptions.